**Where does the access token file go, and in what format?**

*I have `configs/customer.json` for a Linked billing sandbox. Where do I put the actual token?*

Put it in `credentials/customer.json`. The `credentials` folder sits next to `configs`, inside the same configuration directory:

```json
{
  "type": "oauth_token",
  "access_token": "sk-ant-oat01-...",
  "expires_at": 1793635200
}
```

`access_token` is the linked customer's OAuth access token, and `expires_at` is the moment it expires, expressed in Unix seconds.

Timing has two parts. The file must be written before the agent starts, and it must be rewritten immediately after every refresh so that the sandbox has the new token. Linked billing tokens come from Claude Platform OAuth, currently in beta.